**Per-block `citations` in an assistant message**

`citations` is a property of an individual `text` block, not of the response as a whole. When the Claude Messages API answers from `search_result` blocks, each text block drawing on one gets its own array, and connective text may have none. Different blocks can point to different results, as in this abbreviated `content`:

```json
[
  {"type": "text", "text": "Keys can be generated from the dashboard.",
   "citations": [{"type": "search_result_location", "search_result_index": 0}]},
  {"type": "text", "text": "\n\nTo set this up from scratch, you'll need to "},
  {"type": "text", "text": "sign up for an account.",
   "citations": [{"type": "search_result_location", "search_result_index": 1}]}
]
```